**Q: Checking my reading of the basic C++/CLI wrapper in the Zoom plugin's Windows guide: the actual `delete` of the native object lives in the `!` method, not the `~` one?**

That's right. In Pattern 1 of the UI Integration Guide for Zoom Video SDK Windows, the destructor `~ManagedWrapper()` corresponds to `IDisposable.Dispose`, and the finalizer `!ManagedWrapper()` is its fallback. The destructor calls the finalizer and then sets a disposed flag. The finalizer deletes the native pointer if it is set and resets it to `nullptr`.

```cpp
ManagedWrapper::~ManagedWrapper() {
    this->!ManagedWrapper();  // Call finalizer
    m_disposed = true;
}

ManagedWrapper::!ManagedWrapper() {
    if (m_pNative) {
        delete m_pNative;
        m_pNative = nullptr;
    }
}
```